**A two-person requirement met with no approvals**

A Claude Approvals rule with `seats: 2` can be satisfied without anyone clicking approve. It happens when two authors each counted without approving at an earlier commit, and the policy carries approvals over pushes. The cause is a `reuse` key that keeps approvals, since it can keep those earlier authors counting too. The fix is the people-list item `"!pr/authors"`, which takes the authors out of the accounts that count. Use it in the rule's verdict and in each override in `.claude/approvals.yml`:

```yaml
seats: [{ count: 2, from: [humans, "!pr/authors"] }]
```